More than 100 pull requests merged per day is the figure attached to one autonomous agent built on Claude. Pull requests, or PRs, are proposed changes to code that become part of a codebase once merged. The number appears in the description of a Code with Claude London session on building AI-native at enterprise scale, which reports it as the agent's rate at the time. The company that built the agent is Delivery Hero, which was featured in that session alongside Doctolib and monday.com.